When Claude declines a request for safety reasons, a TypeScript application can record what kind of refusal occurred and why by reading structured fields. The Claude API flags the decline with `stop_reason: "refusal"`, and the kind and the reason arrive as `category` and `explanation` inside an object called `stop_details`. A two-part guard comes first:

```typescript
if (response.stop_reason === "refusal" && response.stop_details) {
  const category = response.stop_details.category;
  const explanation = response.stop_details.explanation;
  console.log(category, explanation);
}
```